`message.usage.output_tokens` holds the output token count of a streamed response in the Claude API Rust SDK. The `message` value comes from `final_message()`, which can still be awaited after the event loop has finished, as long as the stream was opened with `accumulate()` so that it builds the final message.

```rust
let mut stream = client.messages().create_stream(params).accumulate().await?;
while let Some(event) = stream.try_next().await? {
    // handle event
}
let message = stream.final_message().await?;
println!("\n{} output tokens", message.usage.output_tokens);
```